**Q: My plan for self-hosted Claude Managed Agents is one deployment with a locked-down environment for untrusted code and a second environment that reaches internal systems. Is that enough separation?**

Two environments won't give you that separation. Each self-hosted deployment serves one tenant at one trust level, and environments in the same deployment don't keep trust levels apart.

The server API key reaches every environment. Also, every caller with a role can run sessions in every environment, using whatever network and files that environment's workers can reach. Workers are the programs that run the agent's shell and file tools, so any caller with a role could run a session in your internal-systems environment. Give each trust level its own deployment, with its own database, server API key, and workers.